**How Claude Approvals reports on a pull request**

Claude Approvals works through a GitHub check. Each pull request that it evaluates gets a check named **Claude Approvals**, which reports who still has to approve the change. The requirements come from a policy file in the repository, `.claude/approvals.yml`. On a branch that requires the check, GitHub can block the merge until the check passes.

The result is not fixed when the pull request opens. Approvals evaluates after events such as a push or an approval, and the status can differ from one evaluation to the next. A push that changes the diff can cause earlier approvals to stop counting, so a status read before a push may be out of date afterward.

Two places on the pull request carry the result. One is the check itself, in the list of checks at the bottom of the **Conversation** tab. The text beside the check's name is called its title, and it states the approval status, for example **Waiting on human review from any person (1/2)**. The other is a comment from Claude in the conversation, which gives the reasons for the result. Approvals edits that one comment as the result changes, so it stays at the point in the conversation where it first appeared.

When a title is unfamiliar, the check's summary gives the cause and the next step. When the next step involves the person who maintains the policy, look at who last changed `.claude/approvals.yml` on the default branch.

Some pull requests have no Claude Approvals check at all. A draft pull request is one example.